A same-origin proxy is the recommended setup for a Zoom Video SDK signature endpoint in the `build-zoom-video-sdk-app` skill of the partner-built Zoom plugin for Claude. The signature is the JWT that authorizes a join, and its endpoint must be reachable from the frontend without CORS issues. An Nginx block forwards `/api/` to the backend on port 3005, with `YOUR_BACKEND_HOST` as a placeholder, and the frontend then uses a relative URL.

```nginx
location /api/ {
    proxy_pass http://YOUR_BACKEND_HOST:3005/api/;
    proxy_http_version 1.1;
    proxy_set_header Host $host;
}
```

```javascript
const response = await fetch('/api/signature', { ... });
```